Old watch lists are piling up for a movie-recommendation chatbot, and its developer is hunting for an API setting that decides how long the bot's saved notes are kept.

With the Claude API memory tool, that decision sits in her own code. Memory storage is client-side: Claude requests file operations, the application runs them against storage it controls, and the developer controls data retention. Clearing last year's lists is done in her directory or database, the same store onto which her handler maps `/memories`.

The memory tool is also eligible for ZDR (zero data retention), with one caveat: restrictions apply to Covered Models. A developer relying on that eligibility should check whether the chosen model is a Covered Model. The tool is available on all Claude 4 and later models through the `tools` entry `{"type": "memory_20250818", "name": "memory"}`.